**We want Claude API costs attributed to Jira tickets, and our ops team likes OpenTelemetry. Does any vendor already integrate with Claude usage data?**

Tempo attributes usage and cost to Jira work items, and Honeycomb offers advanced querying and visualization through OpenTelemetry. Five more partners have ready-to-use integrations for monitoring Claude API usage and cost:

- **CloudZero:** a cloud intelligence platform that tracks and forecasts costs.
- **Datadog:** LLM Observability with automatic tracing and monitoring.
- **Grafana Cloud:** an agentless integration with out-of-the-box dashboards and alerts.
- **Harness:** a FinOps platform for managing cloud and AI costs.
- **Vantage:** a FinOps platform for LLM cost and usage observability.

These partner integrations supply dashboards, alerting and analytics, and they spare you from writing custom code.